**`grade` in `results.jsonl`: allowed types? And where does a judge's reasoning go?**

For evals built with `/claude-api build-eval`, three forms are valid: a bool, a number, or a dict of `{metric_id: number}`. When a model acts as judge against a rubric, put its reasoning in an optional sibling field, `explanation`, shaped as `{metric_id: str}`. It sits next to `grade` on the row, not inside it:

```json
{
  "grade": {"recall": 0.0},
  "explanation": {"recall": "The reply missed the second issue in the ticket."}
}
```

A bare bool or number works when you track a single quality metric. Once you track several, `grade` has to be the dict keyed by metric id.